The notify-and-investigate stage of the response to a compromised MCP tunnel in Claude Enterprise has three steps:

1. Contact your Anthropic account team, and tell them about any token revoke that failed.
2. Rotate OAuth tokens and secrets issued by the servers that the tunnel routes to.
3. Review two sets of logs for unrecognized activity: the tunnel logs saved earlier in the response, and the logs of your MCP servers.